**Telling Claude that the day has changed**

A scheduling assistant on Claude Fable 5.1 holds a conversation that begins in the evening and continues the next morning. The right way to pass along the new date is a message added at the end, with the system prompt left exactly as it was. Regenerating the system prompt with the fresh date would alter content that precedes all existing thinking blocks, make them invalid, and risk a failed request. The cause is the prefix check, which models with preserved thinking apply to thinking blocks that a request sends back.